**Testing the input and output edges of a Python ticket classifier built on Claude**

A classifier modeled on Anthropic's example routing prompt has two pieces of plain string handling that can be checked without calling the Claude API.

*Input edge.* The function `classify_support_request` takes an argument named `ticket_contents`, and an f-string drops that text between `<request>` tags. The TypeScript, C#, Go and Java versions of the example name the variable `ticketContents`, and the PHP version uses `$ticketContents`.

*Output edge.* The prompt asks Claude for a one-sentence summary in `<summary>` tags first, the intent label in `<intent>` tags second, and nothing else. Since each part has its own XML tags, a separate regular expression can capture each one.

```python
import re

ticket_contents = "Pop-up ads are blocking my account page."
fragment = f"<request>{ticket_contents}</request>"
assert fragment == "<request>Pop-up ads are blocking my account page.</request>"

reply = """<summary>The user requests help accessing their web account information.</summary>
<intent>Support, Feedback, Complaint</intent>"""

summary = re.search(r"<summary>(.*?)</summary>", reply, re.DOTALL).group(1).strip()
intent = re.search(r"<intent>(.*?)</intent>", reply, re.DOTALL).group(1).strip()

assert summary.startswith("The user requests help")
assert intent == "Support, Feedback, Complaint"
```

The `reply` fixture is the output that Anthropic's prompt pairs with one of its sample tickets, in which a customer complains that ad pop-ups cover the website and block access to account information. A second useful fixture comes from the same prompt: a thank-you note praising staff, summarized as "User leaves a positive review of their experience." It carries the identical label, `Support, Feedback, Complaint`.

Routing code downstream needs only `intent` to decide who gets the ticket, so a final test can pass that value alone to the assignment logic.